With a list of speed ideas for a Claude API workload and an eval ready to score them, a developer still holds every idea back at first. The setup in use today runs alone, in two copies placed side by side on one set of tasks, and none of the proposed changes takes part. In a measured latency search, where many latency changes get weighed on an eval, this candidate-free step is called the baseline run.